Searching an SDK for a flag got a developer at a solar-panel installer nowhere. He wants the options that let his company turn off Anthropic's review of safety findings or supply its own storage for a quote-drafting tool.

Access comes from accepting terms in the Claude Console. The two offerings are Enterprise Data Controls, which turns off Anthropic Human Review on Anthropic-managed storage, and Enterprise Frontier Safeguards, which lets an organization bring its own storage and do its own review. Eligible enterprise organizations on Claude Platform get both by accepting the terms on the Programs page at https://platform.claude.com/settings/programs. Getting access changes some things, which the organization should read about before accepting.

Enterprise Data Controls is in beta on Claude Platform. It's available under the organization's agreement with Anthropic, such as the Internal use only terms, the Commercial Terms of Service, and the Service Specific Terms.